Claude Fable 5 stays productive over extended periods, a quality called long-horizon autonomy, and it is better at this than Claude Opus 4.8. It completes goal-directed runs that span multiple days, and its retention of instructions is strong across long, complex tasks. The model is particularly effective at end-to-end work on the scale that a person would need hours, days, or weeks to finish.